Whether Claude Tag sessions can reach private address ranges after an admin allows every host depends on where the proxy runs. Behind a self-hosted Agent Proxy they can, although session requests to link-local and known cloud metadata addresses are refused. An Anthropic-hosted environment keeps private and internal network addresses blocked, along with cloud metadata endpoints. Admins running their own proxy should weigh that difference first, before creating the allow-all rule, which is a domain entry with `*` alone as the **Domain**.